Subscribers on the Pro plan or the Team Standard plan who leave their model choice untouched in Claude Code get Opus by default. That default came into effect with Anthropic's release of Claude Opus 5.5, the first model in the Claude 5.5 family. The change was announced for Claude Code specifically and named only those two plans.